**HTTP 403 'Invalid state' during Zoom In-Client OAuth**

A 403 response carrying `{ error: 'Invalid state' }` means, in the Zoom plugin's In-Client OAuth example, that the `state` sent by the frontend differed from the one held in the server session. The example, found in Anthropic's `knowledge-work-plugins` repository, uses this comparison for CSRF protection and runs it ahead of the code exchange, so a mismatched request never reaches that step. The check belongs to the `POST /api/auth/token` route.

```javascript
const { code, state } = req.body;

if (state !== req.session.state) {
  return res.status(403).json({ error: 'Invalid state' });
}
```